**True or false: hosting and authentication for Claude in Microsoft Foundry**

Claude models in Microsoft Foundry run under one of two hosting options, Hosted on Azure or Hosted on Anthropic. Judge each statement, then read the answer.

**1. A model that supports both hosting options is listed twice in the catalog.**
False. Under **Discover > Models** in the new Foundry portal, every model appears once.

**2. The Model version setting decides where a deployment is hosted.**
True. After **Deploy > Custom settings**, expand **Model version settings**, open the **Model version** dropdown and select the version labeled with your hosting option.

**3. Default settings gives you Hosted on Anthropic for a model offered both ways.**
False. For such a model, **Default settings** configures the deployment as Hosted on Azure automatically.

**4. Claude Opus 5.6 can be deployed in the US Data Zone.**
False. `claude-opus-5-6` is hosted on Anthropic only. Azure hosting or a US Data Zone deployment calls for a model hosted on Azure. Check the data retention requirement of Claude Opus 5.6 before you deploy it.

**5. An API key is the right credential for Claude Mythos models.**
False. Foundry supports both API keys and Microsoft Entra ID tokens for Claude, but for Claude Mythos models you use Entra ID tokens.

**6. Two different headers can carry an API key.**
True. Either `api-key` or `x-api-key` works, and you can also hand the key to the SDK.

**7. It is fine to commit the key alongside the code.**
False. Keys never belong in version control or in public, because anyone holding one can send requests to Claude through your Foundry resource.